**Decision guide: does default data handling separate Claude Team from Claude Enterprise?**

A nonprofit comparing the Claude Team and Enterprise plans can set several questions aside, because the answer is identical on both.

| Question | Team | Enterprise |
|---|---|---|
| Training on the organization's data by default? | No | No |
| Default privacy | Same | Same |
| Security certifications | SOC 2, ISO 27001, ISO 42001 | SOC 2, ISO 27001, ISO 42001 |
| Single sign-on (SSO) | Yes | Yes |
| Domain verification | Yes | Yes |
| Just-in-time (JIT) provisioning | Yes | Yes |

JIT provisioning means that a person's account is created the first time they sign in.

**If the concern is model training,** the plan doesn't change the default. Anthropic does not, by default, use conversations (both inputs and outputs), files or connected data from Team or Enterprise accounts to train its models. One exception is under the organization's control. Clicking thumbs-up or thumbs-down on a response submits that conversation to Anthropic as feedback, and it may be used to improve Claude. Owners can switch feedback on or off, so check how it's set on either plan.

**If the concern is sign-in,** a Team plan already includes SSO, domain verification and JIT provisioning. Wanting these three features is not by itself a reason to choose Enterprise.

**If the concern is what binds Anthropic contractually,** read the agreement. This comparison follows Claude Academy's summary for nonprofits, which condenses Anthropic's public documentation and isn't legal advice. Where the summary differs from the organization's agreement with Anthropic, the agreement governs. For most Team plans, that agreement is the Commercial Terms accepted at signup.